**Seeing who is on the team and adding a newcomer**

A new developer joins Kwabena's mobile team on Monday. As team lead, Kwabena wants to check who already belongs to the team's workspace on the Claude API and then bring the newcomer in.

The two tasks share one path and differ only in HTTP method:

```
GET  /v1/organizations/workspaces/{workspace_id}/members
POST /v1/organizations/workspaces/{workspace_id}/members
```

The `GET` request is List Workspace Members, which shows the workspace's members. The `POST` request is Create Workspace Member, which adds one. Kwabena fills in `{workspace_id}` with his team's workspace ID, lists the members to confirm the developer is absent, and then sends the `POST`. Neither call has a user ID in its path. The longer path ending in `/members/{user_id}` is for getting, updating or deleting one member.